**Q: Does the name field on a Linked billing app matter, or can I type an internal label? My product is called Fieldnote.**

It matters, because customers read that name when they approve your app in the Linked billing beta. Lead with your product's name, following the pattern of "Example Analytics for Claude"; in your case, "Fieldnote for Claude" has the same shape. Two restrictions apply. The name can't start with "Claude", "Anthropic", or a look-alike of either, which rules out "Claude Fieldnote". It also can't place "official" next to "Claude" or "Anthropic", so "Fieldnote, Official Claude App" is out as well. You enter the name when you create the OAuth app in the Claude Console.